The first slot of `messages` is off limits, and so is any slot directly followed by a user turn, when an operator instruction is inserted into a Claude API conversation. Allowed positions satisfy two tests. The preceding entry is from the user, or it is an `assistant` message ending in server-tool use. The instruction also closes the list or has an `assistant` turn right after it. These constraints govern the mid-conversation system message, the `{"role": "system", ...}` entry that only some models support.